**Where can sandboxed shell commands write in Claude Code if I haven't configured anything?**

With Claude Code's Bash sandboxing on and no sandbox settings changed, a sandboxed command can write to your working directories, to a temporary folder at `$TMPDIR`, and to some other folders. Bash sandboxing is the feature in which the operating system limits where the shell commands Claude runs can write files and which network hosts they can reach. A command that needs scratch space can therefore use `$TMPDIR`. When a command has to write somewhere beyond the defaults, you can grant more write access, for example with `--add-dir` or the `filesystem.allowWrite` setting in your user settings. Granting write access to a hidden credential location, such as `~/.aws`, can also make it readable to sandboxed commands.